Claude Fable 5.2 and Claude Mythos 5.2, as the destination of a mid-conversation model switch on the Claude API, usually retain the reasoning held in earlier thinking blocks. That is true of a switch from most models and of a switch between the two of them. Two starting models are exceptions: a switch from Claude Sonnet 5.6 or from Claude Opus 5.6 drops the reasoning.